**How do I get commit-message-style output with no "Sure, here you go" on Claude Opus 5.6?**

*I used to prefill the first word in a final `assistant` message. It isn't JSON, so a schema doesn't fit.*

Put both requests in the system prompt, which is the `system` field of a Messages API request. Describe the format there, ask for a direct answer, and end `messages` with a `user` message. Claude Opus 5.6 returns a 400 error for a prefill.

```python
import anthropic

message = anthropic.Anthropic().messages.create(
    model="claude-opus-5-6",
    max_tokens=1024,
    system="Reply with one summary line, a blank line, then a short body. Answer directly, with no introduction.",
    messages=[{"role": "user", "content": "Change: fixed a typo in the README."}],
)
```

You lose one thing in the move. A system prompt instruction, unlike a prefill, doesn't guarantee how the response starts, so have your code check the returned text.